Turning on strict sandbox mode in Claude Code, with `sandbox.allowUnsandboxedCommands: false`, does not sandbox every command as of release 2.1.260. One input path behaves like the user's own terminal, and whatever is typed into it runs outside the sandbox regardless of that setting. That path is the `!` bash-mode prompt.